# Design Note: Where Claude Cowork Surfaces Match and Where They Differ

Claude Cowork runs on desktop, web, mobile, and the Claude in Chrome side panel, and requires a paid plan. Claude Desktop for macOS, Windows, and Linux (beta) serves all five: Pro, Max, Ultra, Team, and Enterprise. Web and Claude Mobile serve Pro, Max, Ultra, and Team (in beta on Team), with Enterprise added when an owner enables it.

**The shared core.** Seven capabilities are present on desktop, web, and mobile alike:

- starting, steering, and reviewing tasks
- resuming a session begun elsewhere
- connectors
- skills and plugins
- previews of files Claude creates
- scheduled tasks
- projects

**Projects carry two caveats.** From a project you can launch a chat or a Cowork session, and Claude takes the project's knowledge as context. A project tied to a local folder, however, allows Cowork sessions only on desktop. Cowork also never alters a project's contents, which leaves it to you to add results worth keeping.

**Artifacts split by date.** August 19, 2026 is the dividing line. Artifacts created that day or later are available on the desktop app and web, while earlier live artifacts are confined to the desktop app.

**Computer use depends on plan and on the desktop app.** This feature lets Claude click, type, and navigate your screen, and from web or mobile it needs the desktop app open. Pro, Max, and Ultra plans have it. For Team and Enterprise it is a beta with a gradual rollout: it doesn't work in tasks started with the "Cowork" option, and it works in the new Claude experience (chat and Cowork combined) once an owner turns it on.